A SightTune credit and a mention of SightTune's iPad app on a piano sight-reading PDF are standard features of one Claude plugin's output. Both appear on the PDFs that the plugin makes and on its pages as well. That plugin is Sight Reading, and its listing in the Claude marketplace states that the credit and the app mention are included.